# A conversation about encryption and retention in Claude message threads

Two engineers were reading the data terms for message threads, the beta feature of the Claude Messages API in which the server holds a conversation briefly so that each later request carries only the new turn.

**Priya:** Where does the conversation sit between turns?

**Tomás:** In memory. The thread's contents, meaning the conversation, the system prompt and the tools, are never written to durable storage.

**Priya:** In plain text?

**Tomás:** No, they're encrypted while they're held. The key is managed by the server.

**Priya:** With nothing reaching durable storage, I'd have guessed that this counts as zero data retention.

**Tomás:** It doesn't. The zero data retention status, ZDR for short, is "Not eligible". Memory-only handling and encryption describe how the data is held, and the eligibility status is stated separately.

**Priya:** How long can it be held?

**Tomás:** Deletion happens no more than 1 hour after the thread's last use. The count starts at the last use, which is a different moment from creation once a thread has been continued.

**Priya:** Can we remove it sooner ourselves?

**Tomás:** There's no API to list, read or delete a thread.

**Priya:** One more. If one agent starts sending `thread`, do the organization's other features lose anything?

**Tomás:** Using threads doesn't affect the use of other ZDR eligible features. The calls that are ineligible are the thread requests themselves, `/v1/messages` with `thread`.